A reviewer pushes back on a design document for a database-migration agent on the Claude API. The document claims that a measured program "proved" cheapest-tier-first testing misses the best setup, and the reviewer wants the claim stated accurately.

In that program, the top tier at low effort was run twice. Its per-run cost came in at about 0.8× the mid tier at medium effort on one draw and about 1.5× on the other, and it solved more cases both times. The supported conclusion is that adjacent tiers' cost bands overlap, so tier order cannot be trusted to give cost order. Two caveats belong in the document. The mid-tier cell was a single draw. It also failed the quality floor, so a bottom-up sweep would have escalated anyway, and no actual miss was observed. The agent's own eval should be re-measured.